**Planning a study app on the Claude API: it condenses chapters, translates passages and explains general history topics. Which tools do I define for those three features?**

None of them needs a tool. Summarization, translation and general-knowledge questions are tasks that Claude can answer from training alone, so you can send the chapter, the passage or the question and read the text that comes back. Tool use, where Claude emits a structured request and your code or Anthropic's servers run an operation, would add a round trip with nothing to gain from it.

The picture changes if a feature reaches beyond text. Saving a student's progress to a record is a side effect, and looking up data specific to your system is a fetch; each of those does require a tool.